**Architecture conversation: a Rust coding agent on Bedrock**

Two engineers were sketching an agent that edits a repository and runs its tests, with Claude reached through Amazon Bedrock's `bedrock-runtime` endpoint.

**Priya:** My first thought was to hand the whole loop to Claude Managed Agents.

**Tomas:** That isn't supported on `bedrock-runtime`. Neither is the group called agent infrastructure: Agent Skills, the MCP connector and programmatic tool calling.

**Priya:** Then what does the agent work with?

**Tomas:** Tool use is supported, and that includes the Bash tool, the Text editor tool, the Memory tool and the Computer use tool. Bash and the text editor cover running tests and changing files.

**Priya:** I also wanted it to look up crate documentation with web search.

**Tomas:** Web search is a server-side tool, and those are out. So are web fetch, code execution and advisor.

**Priya:** And for falling back I had the `fallbacks` parameter in mind.

**Tomas:** Server-side fallback isn't available on this endpoint. We would use the client-side fallback pattern.

**Priya:** Fine. We have a bearer token rather than AWS credentials, and the model is `us.anthropic.claude-opus-4-6-v1`. How does Anthropic's Rust SDK take that?

Tomas typed the builder:

```rust
let client = bedrock::ClientBuilder::from_env()
    .auth(bedrock::Auth::ApiKey("your-bearer-token".into()))
    .region("us-west-2")
    .default_header("anthropic-version", "bedrock-2023-05-31")
    .build()?;
```

**Priya:** Is that header decoration?

**Tomas:** No. Any model numbered 4.6 or lower requires `anthropic-version` set to `bedrock-2023-05-31` on the Rust builder, and ours is numbered 4.6. The `.auth(...)` call is what makes the client use the token.